**Q: Can I change models partway through a voice conversation with Claude? Does my effort setting carry over?**

Changing models is easy: while in Claude's voice mode, tap or click the model selector and pick another one without ending the conversation. You select a model, such as Opus or Sonnet, rather than a specific generation of it, and your plan determines the options.

Don't assume the effort level matches, though. Voice mode can run at a different effort level from the one you set in text chat. When effort shows up in the model selector during voice mode, you can adjust it there.